**Glossary: evaluation terms in Anthropic's Claude Haiku 5.5 subagent benchmark**

**Attempt.** One try at one of 134 repository coding tasks. Each task had five attempts in each of three runs, held October 21 to 23, 2026.

**Hidden tests.** The pass-or-fail graders, which the agent cannot see.

**Subagent configuration.** Claude Opus 5.5 at `medium` effort orchestrating Claude Haiku 5.5 at `medium` through the multiagent orchestration of Claude Managed Agents (type `multiagent_20261001`). One predefined agent served as the subagent, with inline agents and dynamic workflows disabled. It ran with and without a delegation prompt.

**Failure.** Besides failing the tests, an attempt failed if a safety check stopped it, if the platform's safeguard refused a turn, or if it was voided.

**Voided attempt.** An attempt for which the evaluation could not confirm that its safety checks saw every step. Only subagent configurations had any: 72 of 2,010 with the delegation prompt, 57 of them from one run.

**Three-hour cut.** A failure for subagent configurations. The single such attempt by Claude Opus 5.5 alone at `medium` has no result and was left out.

**Paired difference.** A comparison by task within each run, with a 95% bootstrap interval over the 134 tasks. Against Claude Opus 5.5 alone at `medium`, subagents cost 30% to 32% less and passed 3.3 to 4.2 percentage points fewer. Dropping to `low` effort cost 62% less and passed 9.1 fewer; that comparison was added after the runs.

**Mix line.** The calculated straight line from sending some tasks to `low` and the rest to `medium`; it was not run. At their own cost, subagents passed 1.1 points above it without the prompt (1.2 fewer to 3.3 more) and 0.5 with it (2.3 fewer to 3.2 more), so neither above nor below.